Suppose a Claude Managed Agents (beta) agent needs one API, `api.example.com`, and must also install packages. Opening the whole internet is unnecessary, and it is safer to name the host and enable the public registries and code hosts that package managers use. In a cloud environment, that is done through the `networking` setting of type `limited`:

```json
{
  "type": "limited",
  "allowed_hosts": ["api.example.com"],
  "allow_package_managers": true
}
```

An explicit host list of this kind is the recommended way to cut the exposure of `unrestricted` mode.